PDF support on Claude Platform lets Claude read more of a document than its words. When you send a PDF, Claude can read four kinds of content in it: text, pictures, charts and tables. A question about a bar chart on one page or a table on another is thus within the scope of the feature, just as a question about a paragraph is.